**To hook Chatbase up to Claude, I guess I generate an API key and install something locally?**

Neither is needed. The Chatbase connector is a remote MCP server, so there is nothing to install on your machine. Instead of an API key, you sign in with Chatbase over OAuth 2.1, an authorization flow where you log in and grant access. You do need a Chatbase account. The connector works in Claude, in Claude Code and in any MCP client, meaning any application that can connect to MCP servers.